`composer require` with two package names installs the Anthropic PHP SDK for the Claude API along with its recommended HTTP client:

```bash
composer require "anthropic-ai/sdk" "guzzlehttp/guzzle:^7"
```

The first package is the SDK and the second is Guzzle. HTTP traffic in the SDK goes through PSR-18, and any installed PSR-18 client is found automatically. Guzzle is the recommended one because the SDK configures it for streaming with no additional setup.